**Session stream versus thread stream in Managed Agents: if both can preview text, what's the difference?**

They differ in whose text you see. Both Claude Managed Agents stream endpoints accept `event_deltas[]`, the query parameter that enables live previews, and each connection previews only the thread it reads.

| Endpoint | Previews cover |
| --- | --- |
| `GET /v1/sessions/{id}/events/stream` | The primary thread only |
| `GET /v1/sessions/{sid}/threads/{tid}/stream` | The thread named by `{tid}` |

Use the session-level stream to render the primary agent's reply as it is generated, and a thread stream to follow one particular session thread. `GET /v1/sessions/{sid}/threads` lists the threads. The thread endpoints are beta-gated, so a request without the managed-agents beta header gets a 404.